# Exercise with solution: describe a Claude Tag Bundle update in Python

**Task.** Given a `ccr_agent_proxy_profile_updated` event from the Activity Feed as a dictionary, print the repository and plugin changes to a Claude Tag Bundle and flag partial lists. The Claude Tag API is in beta for Claude Enterprise organizations.

```python
def describe(event):
    changed = event.get("updated_fields", [])
    if "github_installation_permissions" in changed:
        for org in event.get("github_access_changes", []):
            print("mode:", org.get("previous_access_mode"), "->", org.get("access_mode"))
            print("write +", org.get("repo_ids_added"), "-", org.get("repo_ids_removed"))
            print("read-only +", org.get("read_only_repo_ids_added"),
                  "-", org.get("read_only_repo_ids_removed"))
            if org.get("repos_truncated"):
                print("write access list was cut")
            if org.get("read_only_repo_ids_truncated"):
                print("read-only list was cut")
    if "plugin_ids" in changed:
        incomplete = event.get("plugin_ids_incomplete")
        if incomplete is None:
            print("plugins changed, not named")
        else:
            print("plugins +", event.get("plugin_ids_added"),
                  "-", event.get("plugin_ids_removed"))
            if incomplete:
                print("plugin lists might omit entries")
```

**Why a loop?** Each GitHub organization whose access changed has its own item.

**Why print the modes?** Adding or removing an `owner/*` entry leaves the write access lists without repositories. The mode value `all` represents `owner/*`.

**Why IDs instead of `repos_added` and `repos_removed`?** Names can be stale. Removed repositories also come with only an ID if an API change comes from an organization storing data outside the US, or if the organization uses, might use, or couldn't be checked for a customer-managed encryption key.

**Why two truncation checks?** Write access lists and read-only lists are flagged independently.

**Why three plugin outcomes?** With no `plugin_ids_incomplete` value, the event doesn't name the plugins. Otherwise each list holds at most 100. A `true` value follows cases such as a cut at 100, removal of an entry that wasn't a valid plugin ID, or an organization that uses a customer-managed encryption key or couldn't be checked for one. In that last case both lists can be empty.